Mapping out where everything lives, an engineer at a film-production company draws her script-breakdown agent's conversations inside the studio's own bucket. Her reasoning is that the Claude Platform workspace is set up with company-supplied storage and in-house review, so all of its data must follow that path.

The setup is Enterprise Frontier Safeguards (EFS), and the agent runs on Claude Managed Agents, whose session data falls outside it. Anthropic stores each session's data, including its prompts and responses, and EFS doesn't cover that data. The map should place session data with Anthropic.

One more note belongs on the map. EFS workspaces always have Anthropic Human Review off, so sessions run there only when the studio uses Claude Platform directly rather than through a cloud provider, uses EFS for its own organization rather than offering it to customers, and has no user profile attached to the workspace.